**Why a custom OAuth callback host gets rejected**

An authorization code that arrives over plaintext `http` is the reason a terminal login accepts only loopback hosts for its callback. Allowed hosts are `localhost`, addresses in `127.0.0.0/8`, and `[::1]`; anything else produces an error that cannot be switched off by any flag. Within that limit, the MCP Inspector CLI and TUI accept a different callback through either the `MCP_OAUTH_CALLBACK_URL` environment variable or the `--callback-url` flag:

```
--callback-url http://[::1]:6276/oauth/callback
```